**Two acronyms next to Claude's citations feature**

*Newbie here. People mention "ZDR" and "HIPAA" when they discuss Claude features. How does citations stand on each of them?*

It is eligible on both counts. Citations is the Claude Messages API feature that ties Claude's statements to the passages of your documents that back them up. Its data handling statuses are these:

| Item | Status of citations |
| --- | --- |
| Zero data retention (ZDR) | Eligible, with restrictions that apply to Covered Models |
| HIPAA readiness | Eligible |

The qualifier matters for ZDR: eligibility there comes with restrictions for the group called Covered Models, so it should not be read as identical for every model. The applicable endpoint for these statuses is `/v1/messages`.